**Q: "Agent Proxy" and "self-hosted Agent Proxy": same thing with a different label?**

They are separate. Agent Proxy is run by Anthropic, and it serves Anthropic-hosted environments. The self-hosted Agent Proxy, in public beta, is one that you run yourself, in your own network, between the Claude Code sessions in your self-hosted environment and the services they call.

The quick way to tell which one concerns you is to ask where the session runs. A session in an Anthropic-hosted environment falls under Agent Proxy, which Anthropic operates. For sessions on your own self-hosted runners, the relevant one is the self-hosted Agent Proxy, which you set up and which needs Claude Tag.